An `ask` call in Claude Managed Agents is a tool call that waits for approval. A script able to use an API key, a Claude API access token or a self-hosted worker's cloud credentials can approve its own call. If the client cannot keep those credentials out of the script's reach, it should record its user's answer before sending it, and run the `ask` call only if that record allows it.